# Near-miss write-up: a valid signature on the wrong MCP tunnel release

**What happened.** An engineer preparing a Claude Enterprise MCP tunnel upgrade copied digests straight from the image registry and ran cosign on them. Every check passed. A colleague then compared the values with the MCP tunnel releases page and found that they belonged to an earlier release.

**Why the check passed.** Anthropic's release workflow signs the Helm chart, the `tunnel-gateway` image (the proxy) and the `tunnel-client` image. Older releases carry valid signatures as well, so a passing result can't show that an artifact is the release you meant to deploy. The chart version and the three digests have to come from the releases page. Each digest starts with `sha256:`, and those values fill the placeholders in every upgrade command.

**What limited the damage.** The engineer had followed the rule of changing no file until the release passes verification, so `values.yaml` and the running install were untouched.

**What the team does now.**

1. Check signatures before each install and each upgrade. Helm, Argo CD and Docker won't do it.
2. Use cosign 3 or later with these two options:

```bash
--certificate-identity-regexp '^https://github\.com/anthropics/(mcp-gateway|tunnel)/\.github/workflows/publish\.yml@refs/heads/main$'
--certificate-oidc-issuer https://token.actions.githubusercontent.com
```

3. Look at the releases page for a new `--certificate-identity-regexp` value, which is published there if the signing identity changes.
4. Once all three artifacts verify, deploy by exactly those digests. A team that uses a private registry copies the release to it at this point.